`client.Beta.Organization.ClaudeTag.SlackChannels.Get` retrieves one ClaudeTag Slack channel by `id`, and `SlackChannels.Update` modifies one. These beta methods in the Anthropic Go SDK target /v1/organizations/claude_tag/slack_channels/{id}: `Get` with an HTTP GET, `Update` with an HTTP POST. Each takes a context, the string `id` and a params struct, and both return `*anthropic.BetaClaudeTagSlackChannel`.

```go
client.Beta.Organization.ClaudeTag.SlackChannels.Get(ctx context.Context, id string, params anthropic.BetaOrganizationClaudeTagSlackChannelGetParams) (*anthropic.BetaClaudeTagSlackChannel, error)

client.Beta.Organization.ClaudeTag.SlackChannels.Update(ctx context.Context, id string, params anthropic.BetaOrganizationClaudeTagSlackChannelUpdateParams) (*anthropic.BetaClaudeTagSlackChannel, error)
```